A developer who tests an MCP server as a custom connector before submitting it gets a preview of what users will see if the listed connector breaks, because the wording is identical in both situations. Failures show up either during the connect and sign-in step or mid-conversation, at the point where Claude invokes a tool on the server. These messages are Claude's connector errors, displayed on claude.ai and in the desktop app for custom and directory MCP connectors alike.